**Q: Writing a runbook for retiring MCP tunnels on Claude Platform. Which Console address should the first step link to?**

Point it at the MCP tunnels page in the Claude Console:

`platform.claude.com/workspaces/default/resources/mcp-tunnels`

This page lists your tunnels, which route traffic to MCP servers inside your private network, and each tunnel's row menu there contains **Archive**. Have the runbook's second step select the workspace that holds the tunnel in the sidebar workspace picker, since tunnels are workspace-scoped. Two cautions belong next to the link: the person following it needs the organization's admin role, and archiving is permanent and stops the tunnel from accepting connections immediately. The feature is in research preview.